In a genomics lab's research assistant, sequence alignments run for ten minutes or more. The developer gave Claude a `start_alignment` tool and a `check_alignment` tool, and the logs now fill with repeated status checks that all report that the job isn't done.

Async tools on the Claude Messages API replace this polling. The application answers the slow custom tool call at once with a `tool_result` whose `status` is `"running"`, and declares the wait tool in `tools`:

```json
{ "type": "wait_20261101", "name": "wait" }
```

Claude calls `wait` when it has nothing else to do or say until the alignment's result arrives. Without that tool, it could only check on the work again and again or end its turn with nothing to say. The application answers the wait call, so the waiting happens on its side. Claude Opus 4.8 and newer models, such as `claude-sonnet-5-5`, support the feature.